The backward-compatibility stance of the Anthropic C# SDK is that compatibility is taken seriously, so that developers can rely on a smooth upgrade experience with the `Anthropic` NuGet package. It is not an absolute guarantee. Certain backward-incompatible changes may still be released as minor versions: those to technically public internals not intended or documented for external use, and those not expected to impact the vast majority of users in practice.